**Design note: one formatter per value shape for settings updates**

Our change log consumes `ClaudeOrganizationSettingsUpdated` activities from the Compliance API endpoint `GET /v1/compliance/activities`. Setting-change entries in `updates` share an outline (`type`, `current_value`, `previous_value`), but the values differ in shape. We map each `type` to a shape and a readable label.

Boolean settings form the largest group. The three Artifact settings belong here: `artifact_publishing_enabled` for publishing, `artifact_external_sharing_enabled` for external sharing and `artifact_presence_enabled` for presence. So does `claude_science_modal_enabled`, the setting that lets members connect Modal cloud compute in the standalone Claude Science desktop app. Each accepts a boolean or null.

String settings need different wording. `claude_science_package_mirror_conda_channel_changed`, for example, reports the HTTPS URL of the organization's conda channel mirror for Claude Science, and null there means that no mirror is set.

```python
SETTINGS = {
    "artifact_publishing_enabled": ("bool", "Artifact publishing"),
    "artifact_external_sharing_enabled": ("bool", "Artifact external sharing"),
    "artifact_presence_enabled": ("bool", "Artifact presence"),
    "claude_science_modal_enabled": ("bool", "Claude Science Modal compute"),
    "claude_science_package_mirror_conda_channel_changed": ("url", "Conda mirror"),
}

def show(shape, value):
    if shape == "bool":
        return {True: "on", False: "off", None: "null"}[value]
    return value or "no mirror set"
```

The Python formatter prints a null boolean as "null" and does not convert it to "off", which keeps the log faithful to what the API returned. Types missing from the table are logged with their raw values.